Multitrack recordings at a mastering studio are huge, and the studio's developer would rather not move them around. Her agent measures loudness and renames stems. She wants to know what would stay on the studio's machine and what would travel if the commands ran locally.

In Claude Managed Agents (beta), a self-hosted sandbox keeps the sandbox's files and processes on your worker, the program you run to execute the agent's bash and file tool calls. The recordings on disk and the processes analyzing them remain in the studio. In a cloud environment, the sandbox's files and state reach Anthropic.

Four things reach Anthropic under either option: the conversation history, tool results, skills, and memory stores. A loudness reading printed by a command is a tool result, so it goes to Anthropic even though the audio file it describes stays on the worker.